A content manager at an online furniture shop keeps getting search questions from colleagues who have never logged into the company's Botify account. They already spend their day in AI assistants, and she would like them to find answers there.

Botify MCP is built for this, according to Botify's listing in the Claude marketplace. The listing says it connects the assistants a team already uses, naming ChatGPT, Claude and a company's own, straight to Botify. The stated result is that "anyone on your team can get answers and get work done without opening the platform." Botify's reasoning is that work is moving into AI tools and Botify data should move with it.

For Claude, she goes to the Botify plugin page at claude.com/marketplace/plugins/botify and uses the "Add to Claude" link.